Does the history still fit, and can this model summarize it on request? An application answers the first question by compacting before the conversation outgrows the model's context window, since a summarization request only works on a conversation that fits. It answers the second by querying the Models API, with the beta header `compact-2026-09-04` attached. The field reporting whether a Claude model supports on-demand compaction is `capabilities.compaction`, which the C# and Go SDKs expose as `Capabilities.Compaction`.